**A nurse just pasted patient details into a public Slack channel. Claude Tag isn't even in that channel. Do we still need to treat it as an incident?**

Yes. Claude Tag, the Claude app for Slack, isn't covered by Anthropic's Business Associate Agreement, and by default its keyword search reaches all public channels in the connected workspace. The response applies when protected health information (PHI) lands in any such public channel, in a channel where Claude is turned on, or in a private channel Claude was invited to. Start by reporting it to your organization's HIPAA privacy officer and following your incident process, then delete the message in Slack. Don't stop there, because the Slack deletion leaves untouched any transcript Anthropic stores that already includes the message.